https://platform.claude.com/customers/user-profiles is the address of the User profiles page in the Claude Console. The owner of a Claude Platform OAuth app (beta) opens it to see the usage of linked customers, listed by user profile, the record that the owner created in their organization to link each customer. The page isn't the only way to get usage. The app's back end can read it too, and that job requires an Admin API credential.